A funnel chart at a staffing agency is meant to show how many employees begin signing in to Claude each day. Grouping events by `actor.email_address` leaves the first step empty, even though the events are clearly arriving.

The address is stored under another name. When an action happens before sign-in completes, such as `sso_login_initiated`, the Compliance API Activity Feed sets `actor.type` to `unauthenticated_user_actor`. That actor's key fields are `unauthenticated_email_address`, `ip_address` and `user_agent`. The `email_address` field that the chart reads belongs to `user_actor`, the type for signed-in claude.ai or Claude Console users.

In Python, choose the field by type:

```python
actor = activity["actor"]
if actor["type"] == "unauthenticated_user_actor":
    email = actor.get("unauthenticated_email_address")
elif actor["type"] == "user_actor":
    email = actor.get("email_address")
```